**What the Claude Platform is for**

The Claude Platform exists to close the gap between chatting with Claude in a browser tab and shipping Claude inside an application. In a chat, Claude answers a question and the thread ends. An application does more: it sends Claude structured requests, hands it tools, lets it act on real systems, and runs that loop for one user or for a million. Building on the Claude Platform is a different skill from prompting.